Lena inherited a billing service and wants to know who changed the tax calculation last spring and what reviewers said about it. She adds the repository to a chat with Claude's GitHub integration, planning to ask about the service's past.

The integration won't bring in that material. It syncs only the files in a repository on a specific branch, meaning their names and their contents. Commit history, pull requests (PRs) and other metadata are not retrieved, so the record of who changed what and the review discussion stay outside what Claude receives.

What the integration does suit is a question about the code as it stands on that branch. Lena can click the "+" button in the lower left corner of the chat, select "Add from GitHub", pick the tax files in the file browser, and ask Claude to explain the logic in them.